**`MessageAccumulator`: what it records and what it returns**

In the Anthropic Java SDK, the class `MessageAccumulator` lives in the package `com.anthropic.helpers` and works alongside a streamed Claude API response. While your code handles each event, for example to display text as it arrives, the accumulator keeps a record of that same event. Out of those records it assembles a `Message` object similar to what the non-streaming API would have given back. One request therefore serves two needs, incremental output and the complete reply.

```java
import com.anthropic.helpers.MessageAccumulator;

MessageAccumulator messageAccumulator = MessageAccumulator.create();
```